Handling untrusted documents falls to just one of the three tiers in the Meeting Prep Agent managed-agent template from Anthropic's anthropics/financial-services repository, where untrusted means inbound emails and documents that clients provide. That tier is limited to two tools, `Read` and `Grep`, so it lacks `Write` and `Edit`, and it is given no connectors. The template calls it `news-reader`.